**Q: Remote vs. local GitHub connector in Claude Desktop on third-party inference: does one have better tools?**

Both expose the same family of GitHub tools. They differ in where the MCP server runs and how users authenticate.

- **Remote connector:** the server runs on GitHub's infrastructure. It authenticates with a personal access token that you, the admin, issue and distribute.
- **Local connector:** the server is bundled in Claude Desktop and runs on the user's device. Users sign in through OAuth device flow, and the token is stored encrypted on the device. In Claude Desktop 20.10192.0 or later, they can use their GitHub CLI sign-in instead, and GitHub CLI keeps the token.

If you would rather not issue or hand out tokens, choose the local connector.